Conference organizers submitted every talk abstract to Claude as one group, asking for a one-line teaser each. Their developer now holds an ID for the group and needs to know when the teasers can be read and how to skip entries that have no usable text.

The group is a Message Batch, Claude Platform's form of batch processing. In the Anthropic Python SDK, a batch has been processed once its `.processing_status` equals `'ended'`. From that point, `client.messages.batches.results(batch_id)` gives entries to loop over. Check each entry's `result.type`, and read `entry.result.message.content` only when the type is `"succeeded"`.

```python
import anthropic

client = anthropic.Anthropic()
batch_id = "batch_abc123"
result_stream = client.messages.batches.results(batch_id)
for entry in result_stream:
    if entry.result.type == "succeeded":
        print(entry.result.message.content)
```

The `if` line keeps the script from printing content for any entry whose result type is something other than `"succeeded"`.